Ngozi, who builds an internal tool for a property manager, pasted an old maintenance ticket and its category at the bottom of her Claude prompt with no label. Rereading it, she cannot tell where her instructions stop and the sample starts.

An example in a prompt for Claude needs three elements. The first is a clear introduction that announces the example. The second is XML tags for structure, such as `<sample_input>` and `<ideal_output>`. The third is a concrete example that demonstrates the behavior wanted. Her rewrite has all three:

```
Here is an example input with an ideal response
<sample_input>
Water is dripping from the ceiling in unit 4B.
</sample_input>
<ideal_output>
Plumbing
</ideal_output>
```

The first line introduces, the tags mark each half, and the leak report shows the desired classification.